A founder preparing a budget for a pet-sitting marketplace copies a comparison table from a mid-2024 article. It lists two Claude API tiers, Build and Scale, and she leaves a cell blank for "which one do we pick?"

That choice was removed. On October 8, 2024, Anthropic deprecated the Build and Scale plans in favor of a standard feature suite, formerly referred to as Build, along with additional features that are available through sales.

Her table needs two different rows. The first is the standard feature suite, which is what the article called Build. The second is any additional feature the marketplace might need, which means a conversation with Anthropic's sales team and not a Scale plan selection. Anthropic directed readers to its API pricing information at claude.com/platform/api for more detail.